**Being asked to sign in to Microsoft 365 again after updating Claude Desktop**

A one-time request to sign in to Microsoft 365 again is expected for connected users who update to Claude Desktop v4.29.0 (2026-10-27) in a third-party deployment. The reason is that this release tied each of the Microsoft 365 connector's saved sign-ins to four values: `tenantId`, `clientId`, `azureCloud` and `continuousAccessEvaluation`. One group sees a lasting difference: Windows users whose `microsoftAuthDefaultAccount` is `enabled` are shown the account picker from that point onward.